PascalCase is the naming convention for properties in the Anthropic C# SDK, and each property is the equivalent of a snake_case field in the Claude API wire format. The underscores drop out and each word is capitalized:

```csharp
Console.WriteLine(response.Usage.OutputTokens); // wire field: output_tokens
Console.WriteLine(response.StopReason);         // wire field: stop_reason
```

With a known wire field name, write the PascalCase property and compile rather than probing the SDK for the snake_case string.